Clear expectations for a project with Claude can be set before any task begins. Claude Academy's AI Fluency course advises opening a conversation, explaining what the project is, and talking through the desired outputs, the approach to each task and the style of engagement with Claude itself, rather than diving straight into execution. Those three topics correspond to Product, Process and Performance Description in the AI Fluency Framework.